**Questions and Answers on the Datarails FinanceOS Plugin for Claude**

*Where is it listed, and for what purpose?*
Datarails FinanceOS appears in Claude's plugin marketplace at claude.com/marketplace/plugins/datarails-financeos. The listing presents it as a way to query and analyze a company's consolidated financial data from Datarails FinanceOS, and it refers to the product as a connector.

*How many tools does it have?*
The listing shows 24. Their names start with `get_`, `list_`, `profile_` or `start_`, and no other prefix appears.

*What do the `start_` tools cover?*
There are four, split between aggregations and distinct values. Each one has a result tool with a matching name:

| Start tool | Result tool |
|---|---|
| `start_aggregation_by_alias` | `get_aggregation_result_by_alias` |
| `start_aggregation_by_id` | `get_aggregation_result_by_id` |
| `start_distinct_values_by_alias` | `get_distinct_values_result_by_alias` |
| `start_distinct_values_by_id` | `get_distinct_values_result_by_id` |

*What pattern do those eight names follow?*
Two operations (aggregation and distinct values), two kinds of tool (start and result) and two forms (`by_alias` and `by_id`) combine to give eight tools, one third of the 24. The suffix of a start tool is repeated in its result tool, so `start_aggregation_by_id` pairs with `get_aggregation_result_by_id`.

*Can starting an aggregation alter the company's financial data?*
The listing says the connector as a whole is read-only. In its words, the connector "never creates, modifies, or deletes financial data in Datarails," and the statement makes no exception for the `start_` tools.